**Sentry plugin for Claude Code: one issue at a time, or can it handle several?**

Several. The Sentry plugin for Claude Code includes an agent named issue-summarizer, which analyzes multiple Sentry issues in parallel. The plugin's listing in the Claude plugin marketplace puts this agent first among its key features, describing it as "the issue-summarizer agent for parallel analysis of multiple issues." It appears there beside automatic pattern detection across error types and root cause investigation with actionable fix suggestions.